Whether a Claude Enterprise MCP tunnel install depends on a beta certificate API comes down to who provides the certificates. An install is one deployment of the containers that link private Model Context Protocol (MCP) servers to claude.ai. Bringing your own certificates is the exception. In all other cases the setup component, which generates the proxy's server certificate and its signing certificate authority, uses a beta interface named the tunnel certificate API.